**Q: I assumed I could put plain words like "submit" in my Claude Code keybindings file, and use any action anywhere. Is that right?**

Not quite, on either count. Actions in Claude Code's `~/.claude/keybindings.json` are written in a `namespace:action` format. Sending a message is `chat:submit`, and showing the task list is `app:toggleTodos`.

Each context, meaning the area of the app where a block of bindings applies, also has its own specific set of available actions. `chat:submit` is available in the `Chat` context, which is the main chat input area, while `app:toggleTodos` is available in the `Global` context, which applies everywhere in the app. When you write a block, choose actions that its context offers.